**`purview_sensitivity_labels` on uploaded files**

`purview_sensitivity_labels` is a field on each entry of a message's `files` array, which lists user uploads, in the response of the Compliance API's Get chat messages endpoint (`GET /v1/compliance/apps/chats/{claude_chat_id}/messages`). It reports the Microsoft Purview sensitivity labels that the file had when it was uploaded. The field takes one of four shapes, Found, NotApplicable, Unreadable or NotChecked, or it is null. Because the values are read from unsigned text inside the file, they serve as a signal to alert on. They are not proof of how the file is classified.